The prospect-intake skill in Anthropic's Claude for Financial Advisors plugin tells Claude to let its own tools decide whether a system is connected. A system is connected and callable if its tools appear in Claude's tool list or come back from a `ToolSearch` by the system's own name. In sessions that offer `ToolSearch`, tools can be held back until it loads them, so Claude should search by name for each system not already listed. Guessing a tool-name prefix is ruled out, because real connector tool names use opaque prefixes.